Omar builds a Model Context Protocol (MCP) server for a hotel chain that exposes tools, prompts and resources. He wants a region value copied into an HTTP header so the load balancer can pick a nearby backend, and he is deciding which request types can carry it.

Custom mirroring is available for tool calls only. In SEP-2243, the proposal created 2026-02-04 for MCP's Streamable HTTP transport, the `x-mcp-header` mechanism, which mirrors a chosen parameter into an `Mcp-Param-{Name}` header, applies solely to `tools/call` requests. The annotation is a JSON Schema extension keyword, and tools are the only MCP primitive with an `inputSchema` that supports such keywords.

Omar therefore annotates the region property in each relevant tool's `inputSchema`. For other traffic he has the standard headers: `Mcp-Method` on all requests, and `Mcp-Name` on `tools/call`, `resources/read` and `prompts/get`. Because the proposal is Final, he should confirm the scope in the current specification.